**Decision guide: flexible or deterministic behavior, as Cresta Conductor approaches it**

Anyone building or maintaining a customer experience agent has three operating requirements to settle: what the agent needs to know, which systems it must access, and where its behavior should be flexible or deterministic. Deterministic behavior here means explicit business rules and controlled tool behavior. Cresta built Conductor, its agent builder on the Claude Agent SDK, so that more teams could apply this judgment without each one starting from scratch. The questions below concern the third requirement.

**Is the workflow enterprise-critical?** If so, harden it. Renjie Li, Engineering Lead for Cresta Conductor, said some workflows have to work all the time, "especially for highly regulated industries with low risk tolerance," and that Conductor helps discover and harden those deterministic requirements.

**Is the design trying to cover every branch?** Li warned against this: "You don't want to go too deterministic, otherwise you create a giant decision tree trying to map out every possible branch."

**Where should a person stay involved?** Conductor draws on historical conversations to help teams identify where a human should stay in the loop and where the model can be given room to adapt.

**Are the boundaries tested?** Setting them does not finish the job. Developers still need to test the deterministic pieces against the requirements they are meant to enforce, and to revise those tests when the business rules change. Conductor's evaluation module holds tests made from the requirements and edge cases captured during the build phases. Teams can then monitor the workflows that must work every time as policies, connected systems, and conversation patterns change.